A smart-greenhouse vendor is writing an integration guide for partners whose systems use six different languages. Each partner must add, edit and read the growing agent's saved notes, and the guide's author has only ever seen the Python call.

For memories in a Claude Managed Agents memory store (beta), the SDK prefix follows each language's style:

- Python and Ruby: `client.beta.memory_stores.memories`
- TypeScript: `client.beta.memoryStores.memories`
- Java: `client.beta().memoryStores().memories()`
- PHP: `$client->beta->memoryStores->memories`
- Rust: `client.beta().memory_stores().memories()`

All six expose `create()`, `update()` and `retrieve()`. A Java partner fetches a memory with `client.beta().memoryStores().memories().retrieve()`, and a PHP partner edits one with `$client->beta->memoryStores->memories->update()`. Rust pairs the snake_case name used by Python with Java-style method calls. In every language, `create()` places a new memory at a path without overwriting, `update()` changes an existing one by ID, and `retrieve()` returns the latest version.